A DevOps engineer named Lars has the path for listing an agent's revisions but no hostname to put in front of it. His game studio keeps a Claude Managed Agents agent on Amazon Bedrock for triaging bug reports, and he wants the base address in a configuration file.

For the beta List Agent Versions endpoint on Amazon Bedrock, Anthropic's example request goes to the regional Bedrock host, which carries the AWS Region in its name:

```
https://bedrock.$AWS_REGION.amazonaws.com/anthropic/v1/agents/$AGENT_ID/versions
```

Lars fills in two variables: `$AWS_REGION` for the Region and `$AGENT_ID` for the agent whose versions he wants. The path starts with `/anthropic/v1/`. The example uses the same `$AWS_REGION` value again in its SigV4 signing option, `--aws-sigv4 "aws:amz:$AWS_REGION:bedrock"`, so one variable in his configuration serves both places.